A user working in Claude's apps cannot grant standing permission for Claude to delete Customer.io data. Each deletion has to be approved by the user, and the always allow setting is not available for that approval. This rule applies to the Customer.io connector, which links Claude to Customer.io accounts and workspaces with read, write, and delete access.